**`anthropic.model_request`, `anthropic.compaction` and `anthropic.session.outcome_evaluation` as a token filter**

`anthropic.model_request`, `anthropic.compaction` and `anthropic.session.outcome_evaluation` form the complete list of OpenTelemetry spans emitted by the Claude API that belong in a token total. A span is one step in a trace. On these three types, sum `gen_ai.usage.input_tokens` and `gen_ai.usage.output_tokens`. Leave every other API span out of the sum, because a request's tokens can be on several of its spans and would be counted more than once.